**Which Anthropic SDK calls get the Managed Agents beta header automatically?**

*I'm reviewing a wrapper around the SDK that a colleague wrote for Claude Managed Agents. He passes the beta value by hand on lots of calls. Where is that redundant?*

The SDK adds `managed-agents-2026-04-01`, the main header for the Managed Agents beta, on every call under six namespaces:

- `client.beta.agents.*`
- `client.beta.environments.*`
- `client.beta.sessions.*`
- `client.beta.vaults.*`
- `client.beta.deployments.*`
- `client.beta.deployment_runs.*`

Passing it manually on those calls is unnecessary. Look closely at two other namespaces while you review. Calls under `client.beta.memory_stores.*` use `agent-memory-2026-07-22` and must not have the main header added. `client.beta.files` does not add the main header, so a listing filtered by `scope_id` needs the explicit value kept.